Whether a Bundle's allow and block entries mean anything in a Claude Tag environment that you host comes down to how its sessions route their traffic. Sessions whose requests skip the proxy are unaffected by an entry such as a block on `api.example.com`, added through the beta Claude Tag API for Claude Enterprise organizations. The entries apply only when those requests travel through an Agent Proxy. That proxy can be one that you operate, which the Claude Code documentation covers under the name self-hosted Agent Proxy.